Build logs are verbose, and the platform engineer at a robotics startup would like far less of them kept. Her debugging agent runs on self-hosted Claude Managed Agents and pulls logs through a Model Context Protocol (MCP) server, the kind of service that gives agents tools for working in another system. Her first plan was a small proxy that trims each log before it arrives.

A setting already covers this. The self-hosted server stores up to 8 MiB of an MCP tool result, and lowering `mcp.max_result_bytes` in the MCP server settings makes it store less.

Two related behaviors are worth knowing while she picks a value. Long results are shortened, so the agent's model might read only part of what the server stored. Responses over 8 MiB are refused outright, leaving the model with an error where the log would have been.